**Sign-in already works for my test users, and now the product team wants Linked billing on the same OAuth app. Do I still follow the normal Sign in with Claude publishing steps?**

No, the publishing path changes. An OAuth app in the Claude Console that offers both Sign in with Claude and Linked billing is tested and published through the Linked billing process instead of the standard sign-in one. That switch doesn't exempt you from the sign-in rules, which continue to apply to the combined app.

Check the client type before you plan the work. Only a confidential client, meaning an app whose back end authenticates with a client secret or a signed JWT, can add Linked billing. Signing in with Claude is a Beta Service, so its behavior can change.